Debugging with the context of real errors while staying in the terminal was one of the examples in Anthropic's June 18, 2025 announcement of remote MCP support, a feature that connects Claude Code to the tools and resources of third-party services. The errors and issues in that example come from Sentry. A developer reaches them by integrating Claude Code with the Sentry MCP server, then uses the context of those issues while working on the fix.